A wall display in a co-working operator's IT room should light up when a colleague asks for a new connected tool in claude.ai. The developer needs an event to watch and a way to show the tool's name.

In Claude Enterprise's Activity Feed, the event is `admin_request_created` with `request_type` equal to `enable_connector`. The member who asked is the actor. Reading the feed requires `read:compliance_activities` or `read:org_audit`.

That activity leaves out which connector was requested. For the name, the display can follow up with the Connectors API, which lists each connector that current members asked for, with its status:

```http
GET /v1/organizations/connector_requests
anthropic-beta: ce-connectors-2026-09-16
```

A Compliance Access Key needs `read:compliance_org_data` and the Compliance API on for that call. The Connectors API is in beta for Claude Enterprise and unavailable with HIPAA readiness enabled.